# Worked Example: Turning Off the Writing Memory Tools on Amazon Bedrock

A developer using Claude Managed Agents on Amazon Bedrock wants an agent to keep the memory tools that read and lose the ones that write. The reading tools are `memory_list`, `memory_read` and `memory_search`. The four to switch off are `memory_write`, `memory_str_replace`, `memory_append` and `memory_delete`.

**Step 1: write one override per tool.** A configuration override for a specific memory tool is a `BetaManagedAgentsMemoryToolConfigParams` object. Its `name` field says which tool the entry configures, and at most one entry per tool is allowed, so four tools need four entries.

**Step 2: set `enabled`.** This field is an optional boolean or null. It decides whether the tool is enabled and available to Claude, and it overrides the `default_config` setting.

```json
[
  { "name": "memory_write", "enabled": false },
  { "name": "memory_str_replace", "enabled": false },
  { "name": "memory_append", "enabled": false },
  { "type": "memory_delete", "name": "memory_delete", "enabled": false }
]
```

**Step 3: check `type`.** The last entry includes `type` and the first three omit it. Both forms are valid, since `type` is optional, but when it is present it must equal `name`.

**An alternative.** If the developer preferred to change how a tool is permitted to run, the entry could set `permission_policy`, which is optional or null and likewise takes precedence over `default_config`. Its value is one of three policy types: `BetaManagedAgentsAlwaysAllowPolicy`, `BetaManagedAgentsAlwaysAskPolicy` or `BetaManagedAgentsAutoPolicy`.